Nadia operates the machines on which her company's Claude Code cloud sessions run. A startup script her team wrote reads three auto mode variables from inside each session, and after an update the script finds them missing.

The change is in the self-hosted runner, the component that runs sessions in a self-hosted environment. Claude Code 2.1.295 (October 8, 2026) changed the runner to stop passing these variables into a session's environment:

```
CCR_AUTO_MODE_ALLOW
CCR_AUTO_MODE_ENVIRONMENT
CCR_AUTO_MODE_SOFT_DENY
```

Their absence inside a session is therefore the intended behavior and not a fault on Nadia's machines. She searches her team's scripts for the three names and removes any reliance on the runner handing them to a session.